**The run1-toml difference report**

The run1-toml difference report is the file `examples/run1-toml/diff-report.md` in Anthropic's GitHub repository `anthropics/code-migration-kit-with-claude-code`. It was preserved from the kit's first dogfood run, a migration of the Python library toml 0.10.2 to TypeScript. The report set two translations of `toml/encoder.py` side by side: Translation A, produced by following the migration rulebook, and Translation B, a scratch baseline. Like the other files in the run1-toml folder, it is a run artifact rather than a runnable demo.